**I was told the search gap after CMEK setup on Claude Enterprise lasts one day at most. Our key dates from September 2026 and things from October don't turn up. Was I misinformed?**

Partly. Content added on the day you add a customer-managed encryption key (CMEK) is one case, but there's a second that applies to you. If the key was added before December 10, 2026, search might miss content added between key setup and December 10, 2026.

With a September 2026 key, October 2026 content falls inside that window. Such content might stay missing from search until it's next updated.